Web fetch, computer use, screenshot capture into Cowork, developer mode in Claude Desktop, and the built-in browser in Cowork and the Code tab are all unavailable once a Claude Enterprise organization applies the HIPAA configuration. That setting brings Claude Code (local mode) and Cowork (local mode), meaning sessions on a member's own computer, under Anthropic's Business Associate Agreement. Web fetch is Claude retrieving a URL, and computer use is Claude controlling the screen. No setting turns any of these five back on. One thing remains: the Preview pane in the Code tab still opens local development servers.